The disk holding a bike-share company's original signing credentials died in March, but Claude has kept answering questions from the fleet-maintenance server. Now a security review asks which credentials are truly in use, and the engineer trusts only what the tooling prints today.

For an MCP tunnel in Claude Enterprise, that output can be incomplete. The tunnel's proxy can use an old certificate authority (CA) that the fingerprint command doesn't print.

So the tunnel check has the engineer, helped by an Owner, add the old fingerprint from the team's records to the list of expected CAs when two things hold. First, a CA was lost, or a CA replacement failed or isn't finished. Second, a proxy might still serve the old server certificate, and that includes a proxy on an added host. The Owner then compares the extended list with **Certificates** on the tunnel's page.